**Why registry data or behavior can change, and where to report problems**

A breaking change or a data reset is possible for anyone who publishes a Model Context Protocol (MCP) server to `https://registry.modelcontextprotocol.io` or reads from it. The reason is the release stage: general availability has not been reached, and the MCP Registry is still a preview. Problems encountered while using it belong in the GitHub issue tracker of the `modelcontextprotocol/registry` repository, which is https://github.com/modelcontextprotocol/registry/issues.